**I'm estimating a port from the Claude Enterprise usage and cost reports to the Usage and Cost Analytics API. What can I leave untouched?**

These all carry over: your key, the earliest date, the 456-day lookback, the 31-day span per request, the user `actor` fields, the metric and amount fields, the `data_refreshed_at` timestamp, the cursor rules for paging, and the organization-level rate limit. Filter and dimension names and values also stay, with two exceptions: `user_ids[]` becomes `actor_ids[]`, and the Claude Tag product value changes from `claude-tag` to `claude_tag`. Because the newer API is in beta, there is exactly one header to add, `anthropic-beta: analytics-usage-cost-2026-08-24`. Budget time for the response shape, which changes from time buckets to rows, and for renaming `bucket_width` to `time_bucket_width`.